Streaming on the Claude Messages API covers more than plain text. A streamed response arrives incrementally over server-sent events, and it includes deltas, which are the partial pieces of content sent while the response is being generated. Those deltas include text deltas, tool use deltas and extended thinking deltas, so all three kinds of content can be received incrementally.